**Q: I'm new to running payroll. What happens if a name shows up on the timesheet that was never set up as a hire, but the hours look totally normal?**

The payroll-prep skill in Anthropic's Small Business plugin tells Claude not to include that name just because the hours look normal. A name with no hire record is either a new person nobody set up or an error, and paying first and sorting it out later creates a tax and classification problem. Claude is told to ask the owner whether it is someone new or a name to match to an existing person:

```
"D. Amara" appears on the sheet with 22 hours. No hire record.
New apprentice, or a name I should be matching to someone?
```